**The report still shows a fixed problem**

Sunita corrected the error that was flagged in her grant-writing plugin, pushed the commit, and went back to the submission form. The same finding is still there, and she suspects that her fix didn't work.

The fix may be fine. A validation report in the Claude plugin directory's developer portal covers only the commit that validation read, so it doesn't change when a new commit is pushed. Sunita is looking at results for her old code.

To get a current report, she stays in the same form, goes to the **Source** step, and selects **Re-validate** after pushing. When the new report has no findings with the **Blocks** result, the kind that prevents submission and is marked **Blocking**, she continues through the form to submit the plugin.